One Claude Code user cannot have two plugin marketplaces that share a name, so someone who already has another author's marketplace under the name you chose can't have yours alongside it. Settle this ahead of pushing your marketplace directory to a git host by choosing a distinctive value that other marketplace authors probably won't use. The value goes in the `name` field at the top level of `.claude-plugin/marketplace.json`, which is separate from the `name` inside each plugin entry.